# How to build a first program dashboard with Claude

These steps suit a nonprofit that wants to begin visualizing program data in Claude. In this example, the first dashboard is meant for staff and volunteers.

1. **Gather the data you already have.** You can begin with today's records, see which patterns show up, and build from there. Save them as an XLSX or CSV file with columns for time periods, program names and the measurements that you track.
2. **Enable code execution and file creation in settings.** Claude needs this setting to produce working Excel dashboards with formulas, charts and conditional formatting.
3. **Pick one program or campaign.** Choose the most important one and ask for a single dashboard that covers it. Visualization capacity is best built incrementally, so leave the other programs for later.
4. **Match the content to the readers.** Staff and volunteers respond to program performance and participant feedback, so ask Claude to put those first:

   > Build an Excel dashboard for our Community CPR Training program from the uploaded CSV. It is for staff and volunteers, so emphasize program performance and participant feedback.

5. **Download and open the file.** The preview in chat shows only basic structure and misses details such as working formulas and frozen header rows.
6. **Update it on a schedule.** Get comfortable refreshing the dashboard regularly, and let it become part of your quarterly routine.
7. **Expand once updates feel effortless.** At that point, add more programs, move to more sophisticated analysis, or create reports tailored to particular audiences.